**A local tool with hostile input**

The sample C program `canary` is not network-facing: it is a local command-line tool that takes a file path from argv. An attacker nevertheless controls the whole input file, as with an email attachment or a download that the user opens. Because the process runs unsandboxed as the invoking user, corrupting its memory means executing code as that user. These three statements, on deployment, attacker control and blast radius, are the sample owner answers (`OWNER_ANSWERS`) in the Claude Cookbook vulnerability detection agent, a Python Claude Agent SDK recipe from April 22, 2026.